Async tools place four duties on the application that calls the Claude Messages API. The application runs the work behind the slow tool, keeps track of which calls are running, does the waiting, and sends each result when it's ready. A running call here is one that was answered with `status: "running"` and has not yet had its final result added to `messages`.